`LanguageModelSession(model:tools:)` accepts client-side tools, meaning tools that execute on the device, in the same form whether the model is Apple's on-device one or Claude. Under Claude for Foundation Models, a beta Swift package for the OS 27 betas, each entry is a type conforming to the framework's `Tool` protocol. Claude calls the tool, and the Foundation Models framework runs it on the device.

```swift
let session = LanguageModelSession(model: model, tools: [FindRestaurantsTool()])
```